# Troubleshooting: A Local MCP Server Contacts an Unknown Host

**Symptom.** A Model Context Protocol (MCP) server running on your machine wraps a single API, yet you see outbound connections from it to some other destination.

**Why it deserves attention.** A server built around one API has a short and predictable list of places to talk to, so traffic outside that list is a signal worth investigating. Local processes normally have unrestricted outbound access, and that open exit converts any overcollection or compromise into data loss. Unexpected egress, meaning outbound traffic, is often the first observable sign that something has gone wrong.

**Restrict and record.** Put an outbound-filtering firewall, or an egress proxy with a domain allowlist, in front of the server. Either one holds the server to its expected destinations and logs the attempts that fall outside them. A stricter arrangement gives every server its own allowlist through a proxy and raises an alert on any other destination.

**If you remove the server.** Rotate every credential it held. For the servers you keep, consider short-lived credentials that a secrets manager or broker issues at launch time in place of static tokens.

**If you keep the server.** Tighten its isolation. For a server in a container, a seccomp profile limits which system calls it can make, and a Linux security module such as AppArmor or SELinux limits what it can reach. Often this takes no more than enabling your distribution's defaults. The next level is a microVM or a separate user account. Pair that isolation with the network controls above, so the sandbox cannot exfiltrate the little that it can see.